# Worked example: one learner's task list and reflection

Priya is starting Claude Academy's AI Capabilities and Limitations course. Its first exercise, "Mapping Your Current AI Use", asks her to list tasks she recently used AI for. Her first draft has four entries: Writing, Research, Meetings, Planning.

None of these entries tells her anything. The exercise contrasts a bare label like "Writing" with a specific description like "drafted a client email explaining a project delay", so she rewrites each one in that style. She then gives every task a single line saying whether the output worked on the first try or needed rework before it was usable. This note is meant as a quick gut check, and she writes her first impression.

| Task | Gut check |
|---|---|
| Drafted a client email explaining a project delay | Landed on the first try |
| Summarized a long article on pricing for my manager | Needed rework |
| Turned my meeting notes into action items | Landed on the first try |
| Outlined a schedule for a team workshop | Needed rework |

The introductory lesson also poses two reflection questions. The first asks which listed tasks felt "safe" to hand to AI, which felt risky, and whether she can articulate why yet. Priya marks the action items as safe and the article summary as risky, though she can't fully say why.

The second asks for one AI behavior, good or bad, that she noticed and couldn't explain at the time. She writes that an assistant once matched the tone she wanted with very little instruction, and that she didn't know how.